One alert was supposed to fire whenever a bike-share rebalancing agent ran into either limit on its planning model: too many questions, or an answer that ran too long. The alert inspects only `stop_reason`, and it has never caught the first case.

The agent uses the Claude API advisor tool (beta), in which a lower-cost executor model consults a stronger advisor model. Its two caps are reported in different places on the `advisor_tool_result` block. Reaching `max_tokens`, the per-call bound on the advisor's thinking plus text, puts `stop_reason: "max_tokens"` on the block. Exceeding `max_uses`, the cap on consultations per request, makes the block's `content` an error object:

```json
{"type": "advisor_tool_result_error", "error_code": "max_uses_exceeded"}
```

The alert therefore needs two checks: one on the block's `stop_reason`, and one on `content` for the type `advisor_tool_result_error` with `error_code` `max_uses_exceeded`.